The Data Processing Addendum (https://www.anthropic.com/legal/data-processing-addendum) and the Commercial Terms of Service (https://www.anthropic.com/legal/commercial-terms) are where to read Anthropic's data use terms for Claude calls through Microsoft Foundry. One exception applies: a customer that negotiated an agreement with Anthropic covering Foundry should consult that agreement instead of these two documents.